**At `low` effort, Claude Opus 4.8 does exactly what I typed and stops there. I assumed effort was a loose hint. Is this intended?**

It's intended. Claude Opus 4.8 follows the effort parameter (the setting that trades intelligence against token spend) strictly, and most of all at the low end. When you run it at `low` or `medium`, it limits its work to what you asked for and doesn't go beyond the request.

That tight scoping helps latency and cost. The tradeoff appears when the task is harder than the setting suits: a moderately complex task at `low` effort carries some risk of under-thinking, meaning the model reasons less than the problem needs.